Beatriz heads HR at a manufacturing firm and has one worry about letting Claude prepare offers: a salary figure reaching the candidate, or going out for signature, before anyone on her team has looked at it.

A short phrase in the Claude Cowork prompt addresses that. Saying the output is for review turns it into a draft that a person approves. In an offer-package request, the wording is:

```
Fill out the offer fields for my review
```

With "for my review" in place, nothing goes to the candidate or to signature until a human has checked the numbers. Claude writes the filled offer to the working folder, the folder on Beatriz's machine that it was given access to in the Claude desktop app. The comp approval is stored there too, so she can compare the draft against the approved figures.